**Q: I've just added the Agility CMS connector to Claude and I'm staring at an empty chat. What sorts of jobs is it meant for?**

The Agility CMS listing in the Claude marketplace suggests six uses for its MCP server, the connector that gives an AI assistant access to your Agility instances:

- Scaffold content models from a spec
- Compose landing pages from a brief
- Audit cross-locale content
- Generate TypeScript types from your schema
- Migrate spreadsheets into product catalogs
- Build a Next.js site with its content models in a single conversation

These are the listing's own examples. They span both audiences it names, developers and marketers, and each is requested in natural language rather than through Agility's admin screens.